Launch day is close for an insurance-quote assistant, and the release manager wants to point production requests at the new workspace the minute it's created. The company offers Enterprise Frontier Safeguards (EFS) on Claude Platform and has just attached its own storage bucket, expecting safety data to land there immediately.

Attaching the bucket and having the change in force aren't guaranteed to be the same moment. Until the bucket change has taken effect, Sealed Safety Data might be written to Anthropic-managed storage and miss the company's bucket. For that reason, a company confirms that the change is active before sending any real traffic to an EFS workspace.

The release checklist should place that confirmation ahead of the traffic cutover. It can sit beside the Claude Console check that **Case review by** shows **My organization** or **My organization (approved user profiles only)**.